**`IN` and `NOT_IN` on string properties**

`IN` and `NOT_IN` are HubSpot CRM search filter operators that take a list through `values: [...]`. When the filtered property is a string property, those values must be lowercase. Values that break this rule silently match nothing. The hubspot-api skill reference in Anthropic's claude-tag-plugins repository puts the requirement in bold among the operators of the search endpoint shown here.

```
POST /crm/v3/objects/{type}/search
```